**Sending an outdated repository name to a Claude Tag Bundle**

A saved repository list can contain a name that has since changed on GitHub. The Claude Tag API, a beta for Claude Enterprise organizations only, generally refuses it. If something else now has that name, the request may succeed and grant access to a different repository. Otherwise the error depends on the change. Renaming a repository yields `400` with `repository_renamed`, and a transfer to another connected GitHub organization can yield the same. Renaming the organization itself makes its old `owner/*` wildcard entry return `repository_not_available`.